Grouping on `GET /v1/organizations/analytics/usage`, the token report of Claude Platform's Usage and Cost Analytics API, is set with `group_by[]`. Its dimensions include `model`, `api_key_id`, `workspace_id`, `service_tier` and `context_window`. With `group_by[]=model`, the bucket width decides the row shape:

```
GET /v1/organizations/analytics/usage?group_by[]=model&time_bucket_width=1d
GET /v1/organizations/analytics/usage?group_by[]=model
```

The first request returns daily rows per model, and the second returns one row per model over the whole range. Both lines leave out the date range and limit for brevity. Claude Enterprise organizations cannot split by API key, workspace or service tier.